An asset-comps competitive map, produced by the workflow of that name in `anthropics/life-sciences`, allots space by competitor level and status. Level 3 or 4 competitors get one 1-2 sentence bullet if marketed, or one Pipeline table row if in development. Level 1 or 2 pipeline programs get a paragraph (2-3 sentences late-stage, 1-2 early-stage, or their group's paragraph if they share a group row in the Main rivals table) plus a Pipeline row. Withdrawn programs at any level get only a Withdrawn/Failed table row stating what happened, why, and the lessons for the subject asset.